Priya maintains a Node service for a bike shop, where Claude checks inventory. Her file has grown a `while (true)` loop, a check on `stop_reason`, and lines that append each function's output to `messages`, and she copies the whole block into every new script. The tool runner in the Claude SDKs replaces that block. It ships in beta for TypeScript, Python, Ruby, C#, Go, Java and PHP, and it handles the tool use and tool result loop internally. Priya writes no while loop, no stop reason switch and no code that pushes results back into `messages`. In TypeScript, with `client` as her SDK client and `stockTool` as a tool defined through `betaZodTool()`:

```typescript
const runner = client.beta.messages.toolRunner({
  model: "claude-sonnet-5",
  max_tokens: 1024,
  messages: [{ role: "user", content: "Do we have 26-inch inner tubes?" }],
  tools: [stockTool],
});
const finalMessage = await runner;
```